"I already made the tag," says the organization owner at a furniture design company. The developer, looking at Admin API output full of `project_tag_key` objects, is unsure whether they mean the same thing. They are setting up cost reporting for Claude Enterprise.

They do mean the same object. In Claude Enterprise project tags, a beta feature, the category that an organization reports on is a tag key in the Admin API, while claude.ai calls it a tag. So the owner's "tag" named `cost_code` or `team` is the developer's tag key. The value is the code placed under that key, for example `CC-4410`. A project tag has both parts, key and value, such as `cost_code` set to `CC-4410` on one claude.ai project. The owner has created the key, and the developer's system still has to set a value on each project.